**The `Session was interrupted` card in Claude Desktop**

`Session was interrupted` is an error card that appears in a Claude Desktop SSH session, where Claude Code runs on a remote machine. It means that the session stopped, for example because the Claude Code process on that machine ended. To carry on, select **Try again** or send `continue`. The exception is a card that tells you to send your message again, in which case you resend the message. If the same card keeps coming back, get Desktop's logs.